**Why no further dialog appears after clicking Turn on**

An admin enabling Claude Code's Code Review may confirm the first dialog and see nothing else open. That is expected when the Claude organization had the Claude GitHub App linked already, or had repositories added already: the feature is now on. The dialog in question is titled **Turn on Code review**, its button reads **Turn on**, and it is reached by flipping the switch under **Review** in Organization settings > Claude Ship on claude.ai, which is the first step of setup.